Hana's lab-schedule widget stays blank in Claude Desktop. It connects, its height isn't zero, and she has run out of ideas. Her server runs on her own machine through `claude_desktop_config.json`.

When an MCP App (an interface shown for an MCP tool call) stays invisible with no cause found, a second connection offers a comparison. This applies if the server runs locally and can also serve Streamable HTTP. Hana exposes the server through a tunnel and adds it as a custom connector too; on Team and Enterprise plans, an Owner adds the connector for the organization. She turns the connector on in a chat and compares the same tool call on both connections.

If the server has no sign-in, anyone who can reach the tunnel's URL can call its tools, so she shuts the tunnel down as soon as she finishes.